**Q: My eval reruns the same questions against the Claude cookbook's summary-indexed DB. Does each rerun re-embed the queries?**

Repeated queries are served from a cache. The `search` method of the Python class `SummaryIndexedVectorDB`, from the Claude Cookbook retrieval augmented generation (RAG) guide published July 2, 2024, keeps a `query_cache` dict keyed by the query text. A query already in that dict reuses its stored embedding with no new call to Voyage AI. A new query is embedded with `voyage-2`, the same model used for the documents.

```python
if query in self.query_cache:
    query_embedding = self.query_cache[query]
else:
    query_embedding = self.client.embed([query], model="voyage-2").embeddings[0]
    self.query_cache[query] = query_embedding
```

Every search also calls `save_db()` before returning its results, which writes the cache to disk along with the embeddings and metadata.